`/apollo:sequence-load` is the Apollo plugin skill for Claude Code and Cowork that fills an outreach sequence. It finds contacts that match the user's targeting criteria, enriches them, and creates them as contacts with deduplication. It then bulk-adds them to an existing Apollo sequence. Candidates are previewed before enrollment, and a full summary is shown afterward.